**Q: I'm new to this. Can someone give me the big picture of the sysVI workflow before I dig into the code?**

The scvi-tools skill in Anthropic's bio-research plugin lays out its basic workflow for sysVI (System Variational Inference, an extension of scVI for cross-technology or cross-study data) in four steps. First, prepare the data: load the datasets, label each with its system, such as 10x or Smart-seq2, concatenate them and store the raw counts. Second, select highly variable genes (HVGs), taking the system into account. Third, set up and train the model; the example code uses the standard SCVI class with system as a covariate. Fourth, extract representations: pull out the latent representation, cluster and visualize it, and check the integration on a UMAP plot.